Expiry reaches a Zoom Meeting SDK app through two separate callbacks on the IAuthServiceEvent interface, as described in the partner-built Zoom plugin's Windows guide. A 10-minute warning that the Zoom auth identity will expire soon comes through `onZoomAuthIdentityExpired()`. Notice that the Zoom identity has already expired, so the token must be regenerated, comes through `onZoomIdentityExpired()`.